Optiver, a global trading firm, runs an agentic coding suite as one of its evals for new models. Results on this suite vary more from run to run than on Optiver's trading-intern exam. When Optiver compared Claude Opus 5.5 with Claude Opus 5 on the suite, both models ran at high effort, the setting that governs how much a model reasons, checks and explores before answering. Opus 5.5 matched Opus 5's judged quality while taking 31% fewer agent turns and using 21% fewer output tokens.